**Logging what a marketplace check actually covered**

A CI job that logs the branch name from each plugin marketplace validation will often log nothing. The Plugins API for Claude Enterprise leaves the report's `ref` as `null` when an archive was uploaded, when a commit SHA was requested, and when no branch was named and the default branch was read. The validated commit is reported separately in `commit_sha`. Treat that field with care for a Git host's ZIP download: it repeats, unverified, whatever commit the host wrote in the file's comment field, if there is one.